A project manager at a hospitality group, Aiko Ferreira, has been asked to build a timeline for bringing chat and Cowork together for the company's Claude members. Her draft spreadsheet has a dozen tasks in no particular order, and she cannot tell whether the pilot belongs before or after the security sign-off.

What she is planning is a move to unified Claude, which combines chat and Cowork in one experience. The Claude Academy collection "Move your organization to unified Claude," meant for Enterprise Owners, admins and security teams, sets out four stages in this order:

1. Understand the change.
2. Review security.
3. Set up and pilot.
4. Roll out to everyone.

That sequence settles her question: the security review is stage two, so it comes before the pilot in stage three. She can sort her tasks under these four headings.